**The `/sandbox` command and its save errors in Claude Code**

The `/sandbox` command in Claude Code changes settings for Bash sandboxing, the feature that runs Claude's shell commands in a sandbox limiting where they can write and which hosts they can reach. The command can fail to save a change. Three errors it can report are `Sandbox settings can't be changed here`, `Sandboxing needs WSL2`, and `Sandbox settings not changed`. Each has its own fix: changing the source that sets certain sandbox keys, moving a Linux distribution from WSL1 to WSL2, or resolving what stopped the write to `.claude/settings.local.json`.